AWS Context, a plugin that Amazon Web Services made, is described in its Claude marketplace listing as a way to ground coding agents in an organization's knowledge. The listing's own wording is "Ground coding agents in your organization's knowledge with AWS Context." That statement of purpose comes from the listing, which carries the "Anthropic verified" label.